**Q: I'd like Claude to quit generating once it writes `END`. Also, how would I know afterwards whether it hit my marker or simply finished?**

Pass your marker in the optional `stop_sequences` array of the Claude Messages API request:

```json
{"stop_sequences": ["END"]}
```

The response's `stop_reason` tells the two cases apart. When the model completes its turn naturally, `stop_reason` is `"end_turn"`. When generation halts because the model reached one of your custom strings, `stop_reason` is `"stop_sequence"`, and a separate response field, `stop_sequence`, holds the string that matched. That second field is handy when the array has several entries, since it shows which one ended the output.